`connector_id` and `blocked` are two fields of a Connector Request in the beta Connectors API for Claude Enterprise. `connector_id` is the ID of the organization's Connector for the directory listing, prefixed `mcpsrv_`, however that Connector was added. It is null while the organization has none, including after it removed one. `blocked` is a boolean that says whether a Connector Request Block is set, so that members cannot ask for the connector.